An app that needs to show users Claude's reasoning should request a thinking summary, and an app that wants nothing but the notes between tool calls should use progress updates. A status line during the reasoning is a third need, met on the Claude Messages API by thinking titles (beta, `thinking.display` set to `"titles"`, streamed requests only). Asking for titles means giving up summaries for that request, because each thinking block carries titles where its summary would have been.